**Can one model allowlist serve both our Anthropic-hosted Foundry and Google-managed Google Cloud services? The requirement is interleaved thinking.**

Yes. Microsoft Foundry (hosted on Anthropic) and Claude Models on Google Cloud (Google managed) support the same models for interleaved thinking, which is reasoning between tool calls. Seventeen are Available on the Messages API:

* Six Fable and Mythos models: Claude Fable 5.2, 5.1 and 5, and Claude Mythos 5.2, 5.1 and 5
* Six Claude Opus models: 4.6, 4.7, 4.8, 5, 5.5 and 5.6
* Four Claude Sonnet models: 4.6, 5, 5.5 and 5.6
* Claude Haiku 5.5

Both platforms also carry Claude Opus 4.5 and Claude Haiku 4.5 in beta, which interleave only with the deprecated extended thinking and the beta header.